**Q: I raised max tokens for one long answer on a Claude message thread, and later turns still use the higher value. Shouldn't it reset?**

It won't. An update on the SDK's message thread helper (beta header `message-threads-2026-08-12`) sends no request and stays in force for every later turn. To go back, update the field again. The syntax by language:

- Python, TypeScript, Ruby: `thread.update(...)`
- C#: `thread.Update(p => p with { ... })`
- Java: `thread.update(b -> ...)`
- PHP: `$thread->update([...])`
- Go: direct assignment, such as `thread.Params.MaxTokens = ...`

There is a limit. After the thread's first response, `system`, `tools`, and the fixed fields (values that must match what is stored with the thread) can't be changed this way. Those need a new thread from the params or a fork updated before its first turn.